**Stage file transfers need a Snowflake driver**

Transferring files with a Snowflake stage cannot be done by submitting SQL to the Snowflake SQL API v2, so that task belongs to a driver. The statements concerned are `PUT` and `GET`. A second gap, according to the snowflake-api skill in Anthropic's claude-tag-plugins repository, affects certain stored procedures: some of those whose result sets come back in Arrow format fail over the API as well.